Major version 0 is where a TypeScript project stays if it sends requests to Claude models numbered 4.6 or lower on `bedrock-runtime` in Amazon Bedrock, because the latest SDK defaults to API version `2026-10-21` and those requests can fail with a 400 error. AWS's Bedrock client, added with `npm install @aws-sdk/client-bedrock`, is an extra for Anthropic's model-listing example. The Anthropic package itself is `@anthropic-ai/bedrock-sdk`:

```bash
npm install @anthropic-ai/bedrock-sdk@0
```